**My GCE instance already runs as the Compute Engine default service account. Good enough for federating to the Claude API? Anything else I need first?**

Not quite. Workload Identity Federation (WIF), which exchanges a Google identity token for a short-lived Claude API access token, calls for a user-managed Google service account attached to the workload. The Compute Engine default service account doesn't meet that prerequisite, so attach a dedicated account, such as `inference-worker@my-project.iam.gserviceaccount.com`.

You also need rights on the Anthropic side. In the Claude Console for your Anthropic organization, you must be permitted to create three kinds of resource: service accounts, federation issuers (which register who signs the tokens), and federation rules (which match token claims to an Anthropic service account).